**How many quizzes, and how long?**

*I assumed "AI Capabilities and Limitations" on Claude Academy has a quiz after every topic, so four or more in total. How much time should I set aside for them?*

There is only one, labeled Quiz 1 of 1. It is called the Course Quiz, and Claude Academy lists it at 8 minutes. You won't meet it between topics: its place is near the very end of the course, directly after the "Next Steps" lesson. The item that follows the Course Quiz is the completion badge. What each of the four core topics has after its main lesson is a "Try It Out" lesson.